Finding out where your Claude Code sessions hit friction, such as requests that were misunderstood or code that came out buggy, calls for a view of working habits rather than a token total. Claude Code can produce that as an HTML report, which also describes what you work on and suggests ways to use the tool more effectively. It draws on recent sessions from this machine only, leaving out claude.ai and other devices. The command that generates it is `/insights`.